**Upload, then add: timing in a Claude Tag plugin pipeline**

A job that uploads a plugin and immediately adds it to a Bundle may get a `400` from the Claude Tag API (beta, Claude Enterprise only). Wait for the content scan of the plugin to finish, and retry the request. The same error covers any added ID that names no plugin the organization can add, and comparing the IDs in `error.details.plugin_ids` with the conditions for adding plugins is the general check. The code to match on is `plugin_not_available`.